**Q: A colleague told me the Plugin Management plugin for Claude only generates new plugins and can't touch things like MCP server setup. Is that right?**

No, your colleague has it too narrow. The Claude marketplace listing for Plugin Management says that, besides creating plugins, it lets you configure MCP servers, adjust how a plugin behaves, and adapt templates so that they match how your team works. The listing's own sentence reads: "Configure MCP servers, adjust plugin behavior, and adapt templates to match how your team works." MCP server configuration is the first of the three capabilities named there, next to plugin behavior and templates. These are the listing's claims about the plugin, which it presents as a way to create, customize and manage plugins for an organization's tools and workflows.